`check-email-results`, a skill in the Email Marketing for GoHighLevel plugin from the Claude marketplace, reads the results of an email campaign and puts them in plain words. It covers opens, clicks, unsubscribes, spam reports and bounces, and it says what to do next. Its description says to use it when someone asks a question such as "how did our newsletter do".